**Keeping parallel Claude Code tasks apart**

Working on several tasks at once leaves several saved Claude Code conversations to tell apart, and that is the situation in which descriptive session names help the most. With one set, the conversation is easy to find in the session picker and can be called up by that label. How to return depends on the route. For a name set in the CLI or from claude.ai, use `/resume <name>` or `claude --resume <name>`, while the desktop app is the place to resume a desktop-app session.